The Claude Ultra plan costs $200 per month. That figure is for web subscriptions only, and mobile pricing may vary depending on the app platform through which a person subscribes. Anthropic can change both the price and the plans at its discretion, so the $200 monthly web price is not fixed permanently.